**My manager wants something concrete to show stakeholders at our Claude Enterprise kickoff. Will the Claude Academy course leave me with a deliverable, or is it just reading?**

You come away with a rollout plan. "Deploying Claude Enterprise with Confidence" introduces a work-along companion in Lesson 1, and you fill it in lesson by lesson as you go. The companion records what you decide and who owns each decision. By the end it becomes the rollout plan that you keep and walk your stakeholders through at kickoff. Its contents follow the five decisions the course teaches for Claude Enterprise: Structure & Identity, Access, Governance, Spend, and Visibility.